Progress and results from Claude on a GitHub issue or pull request appear in one place: the initial comment, which Claude edits as the work goes on. A person following the task reads that comment and should not expect a series of new ones. This single-comment behavior belongs to Claude Code Action (anthropics/claude-code-action), whose documentation states that Claude "only acts by updating its initial comment."